Two features share a codebase at a wedding-planning app. The seating-chart helper uses Claude Models on Google Cloud (Anthropic managed), and a new toast-writing feature on Cloud Run will call the Claude API. The developer wonders whether both need the same sign-in arrangement.

They do not. The seating-chart helper authenticates with Google Cloud credentials and needs no Workload Identity Federation (WIF) setup at all. WIF from Google Cloud is the arrangement in which a workload exchanges a Google-signed identity token for a short-lived Claude API access token, and it is meant for Google Cloud workloads that call the Claude API. Only the toast writer fits that description. For that service, the developer registers the issuer `https://accounts.google.com` with Anthropic, binds the Google service account to an Anthropic service account, and exchanges tokens. The seating-chart code stays on its Google Cloud credentials.